**Publishing the DNS proof before logging in to the MCP Registry**

Several minutes may pass between saving a TXT record in a DNS provider's control panel and that record propagating. For DNS authentication to the official MCP Registry, which is in preview, this wait sits between adding the record and logging in. Placement follows the SPF style, meaning the bare domain apex like `example.com`, rather than the DKIM style of a selector subdomain; a selector record causes a generic signature error. After a key rotation, delete the old apex record, because a stale one is tried first and verification fails. With the record propagated, run `mcp-publisher login dns`.